After the server team got sandboxing working on a build host, Chloé noticed that Claude, in her Claude Desktop session over SSH, ran shell commands without asking her, although a rule required approval for all Bash commands.

The explanation sat in a project settings file on the host, which set `sandbox.autoAllowBashIfSandboxed` to `true`. When a sandbox starts on a host where none ran before, a `true` for that key in a user's, a project's or a local settings file takes effect. Outside Auto mode, Bash commands that run in the sandbox then go ahead with no prompt, even past an ask rule covering all of Bash. Administrators who start requiring a sandbox on a host, for example through Claude Code managed settings, should look for this value in those files beforehand.